**Sizing rule for `dispatcher.retentionDays`**

`dispatcher.retentionDays` should exceed the sum of two durations: the longest time a session waits for its next message, and the longest outage of the install. The value, used by self-hosted Claude Managed Agents on Kubernetes, is the number of days a sandbox must be stopped before the dispatcher can delete the session's volume. After that deletion, the next sandbox for the session starts with its `/workspace` files gone, and only fresh clones of its repositories are present.